Each time someone presses a button in a security-review app, the backend makes two calls, one to open a run and another to send the first instruction. In Claude Managed Agents (beta, header `managed-agents-2026-04-01`), one call is enough. The optional `initial_events` array in the CreateSession request body sends events at creation and starts the agent loop in the same call.

```json
{
  "agent": "agent_abc123",
  "environment_id": "env_abc123",
  "initial_events": [
    {
      "type": "user.message",
      "content": [{ "type": "text", "text": "Review the auth module." }]
    }
  ]
}
```

A `user.message` event carries a `content` array, here with a single text block. The array holds at most 50 events, and only `user.message` and `user.define_outcome` are accepted, which rules out `system.message` and the tool-result kinds. Validation is all-or-nothing, so the backend should check every event's type before sending.